# Reference: The Five Operations of roadmap-update

In Anthropic's Product Management plugin, the roadmap-update skill sorts roadmap requests into five operations. Each comes with its own instructions about what Claude should ask for and what it should do.

| Operation | What Claude asks or gathers | What Claude does |
|---|---|---|
| Add item | Name, description, priority, estimated effort, target timeframe, owner, dependencies | Suggests where the item fits, based on current priorities and capacity |
| Update status | For "at risk" or "blocked" items, the blocker and the mitigation plan | Offers the options not started, in progress, at risk, blocked, completed, cut |
| Reprioritize | What changed: new information, strategy shift, resource change or customer feedback | Applies a prioritization framework if helpful and shows a before/after comparison |
| Move timeline | Why: scope change, dependency slip or resource constraint | Identifies downstream impacts on dependent items and flags items that move past hard deadlines |
| Create new roadmap | Timeframe (quarter, half, year), format preference, list of initiatives to include | Builds the roadmap from scratch |

The prioritization frameworks that the skill names are RICE (a score computed as (Reach x Impact x Confidence) / Effort), MoSCoW (Must have, Should have, Could have, Won't have), ICE (a simpler score than RICE) and value-vs-effort. Using one is conditional: the skill calls for a framework only where it helps.

For a new roadmap, the format options Claude raises are Now/Next/Later, quarterly columns and OKR-aligned, where OKR stands for Objectives and Key Results.

Two of the operations begin by asking for a reason. Reprioritizing starts with what changed, and moving a timeline starts with why the dates are shifting.